Tomás, a data engineer, installed a Claude Code plugin called `my-plugin` that ships with a database server under the key `db`. He wants a script to run before each database call and wrote the hook matcher `mcp__db__.*`. Nothing ever triggers it.

Tools from a plugin-bundled MCP server carry a scoped name that includes the plugin: `mcp__plugin_<plugin-name>_<server-name>__<tool>`. A matcher written against the bare server key never fires for them. In his case the `query` tool appears as `mcp__plugin_my-plugin_db__query`, and the matcher for every tool from that server is `mcp__plugin_my-plugin_db__.*`:

```json
{
  "hooks": {
    "PreToolUse": [
      {
        "matcher": "mcp__plugin_my-plugin_db__.*",
        "hooks": [
          {
            "type": "command",
            "command": "/path/to/check-db-call.sh"
          }
        ]
      }
    ]
  }
}
```

If he narrows a single handler with its `if` field, the same scoped tool name goes there too.